# `chmod +x` and `jq` for Bash hook scripts

`chmod +x` marks a hook script as executable, which Claude Code needs on macOS and Linux before it can run the file. For the example script that blocks `rm -rf`, run this from a shell in the project directory:

```bash
chmod +x .claude/hooks/block-rm.sh
```

`jq` is the second prerequisite. The Bash hook examples that parse their JSON input rely on it, so install `jq` and confirm that it is on your `PATH` before trying them.